At a site about to open a trial, the clinic manager is assigning staff. He needs to know who may run a particular cognitive test, what happens right after dosing, and what to record when someone leaves early.

The FDA clinical protocol template from the clinical-trial-protocol skill (anthropics/healthcare GitHub repository) asks protocol authors to settle these points in Section 8.1, Efficacy Assessments. It calls for the procedures for administering the study intervention and the follow-up procedures after administration, such as assessment of vital signs. It also asks for specifics about subsequent follow-up visits and unscheduled visits, and a note on whether a specifically qualified person, for example a physician or psychologist, should perform any assessment.

For participants who discontinue or withdraw early, the template says it is important to capture the rationale during the final visit, with details in Section 7.